A Claude Enterprise organization that wants its own service to allow or deny governed Claude requests does so by running an HTTPS server for Anthropic to call. Each governed request reaches that server as a signed `POST` containing the conversation transcript, and the reply is the verdict. This service is called an AI security server, and it is what an Inference hooks integration consists of. The feature is not offered to organizations outside Claude Enterprise.